**I figured the reviewer was a local rules engine. Am I wrong?**

*Since we host Claude Managed Agents ourselves, I told my lead that risk detection runs entirely on our hardware at no extra cost.*

You'll need to correct both points. Risk detection, the daily review of agent sessions for risky behavior, works by calling Claude Haiku 5.5 through your inference provider, and those calls are billed to your organization.

Session history therefore goes to the provider. Each check sends the content of every session that it reviews. If a credential appears in a tool result in one of those sessions, the credential is sent along with the rest of the content.